**Five mistaken beliefs about upgrading to the `anthropic` Python SDK 1.x**

**"The new SDK will fix the 404 from my old completions script."** The 404 comes from the model. `claude-2.x` and `claude-instant-*` are retired and fail on every SDK version. While porting to Messages, keep a model that is still served, or else switch to `claude-opus-5-6` and validate the completions-era prompt against it.

**"The SDK dropped `temperature`, so the Claude API dropped it too."** The 1.x signatures and the API are separate matters. API version `2023-06-01` still has `temperature`, `top_p` and `top_k`, and each model decides whether to accept them. Version `2026-10-21` rejects all three, whatever the model.

**"Sending the default value is harmless."** That depends on the model. Claude Sonnet 5.6, Sonnet 5.5, Sonnet 5 and Haiku 5.5 object only to non-default values. Opus 4.7 and later answer with a 400 whenever one of the parameters is present, default or not.

**"Batch requests strip the removed keys."** `messages.batches.create()` neither raises nor strips. A type checker flags the key in a request's `params` dict because the TypedDict no longer lists it, and the SDK sends it anyway. Leaving it there is right only when the request depends on the setting, pins an accepting model and uses `2023-06-01`.

**"`stream()` still has `output_format`, so my schema dict is fine."** The parameter now takes only a type such as a Pydantic model. A dict or TypedDict, accepted in 0.x, raises `TypeError` on `messages.stream()`, `messages.count_tokens()` and `beta.messages.stream()`. It has to be passed this way:

```python
with client.messages.stream(..., output_config={"format": {"type": "json_schema", "schema": schema}}) as stream:
    message = stream.get_final_message()
```